**Q: The Zoom plugin's ui-toolkit skill has a RUNBOOK.md. I take it every agent skill has to include a runbook like that to be valid?**

No, a runbook isn't required. The UI Toolkit 5-Minute Preflight Runbook, part of the partner-built Zoom plugin in anthropics/knowledge-work-plugins, addresses this in its own "Skill Doc Standard Note." It names `SKILL.md` as the agent-skill standard entrypoint and adds that `SKILL.md` is also a navigation convention for larger skill docs. About itself, the runbook says it is "an operational convention (recommended), not a required skill file." So `SKILL.md` is the standard way into a skill, while `RUNBOOK.md` is a recommended checklist for catching common Zoom UI Toolkit failures.